**`MERCHANT_MCP_UNSAFE_ALLOW_NO_AUTH`**

`MERCHANT_MCP_UNSAFE_ALLOW_NO_AUTH` is an environment variable of merchant-mcp-server, the MCP server for the hosted merchant agent in Anthropic's anthropics/commerce-agents repository. Setting it to `1` states that your authenticating gateway is in front of the server. Without that statement, the server refuses any host other than loopback. The check is implemented in `commerce_common.mcp_server`.

```bash
MERCHANT_MCP_UNSAFE_ALLOW_NO_AUTH=1
```